**Cancelling a Claude Code question with a single key in vim mode**

*Double-tapping Escape to dismiss Claude's questions in vim mode is getting old. Is there a one-press way?*

Yes, for questions where you select one option. In `~/.claude/keybindings.json`, bind another key, one pressed with Ctrl or Alt, to the `select:cancel` action in the `Select` context, which covers generic select and list components. Pressing that key in the question's `Other` row closes the question, and it makes no difference whether the row is in INSERT or NORMAL mode.

Two situations are excluded. The bound key does not cancel in screen reader mode, nor in a question that lets you select several options. Escape remains the way to cancel in both cases.